One hour is the lifetime of the credential that an attested iPhone or Mac app holds when it calls the Claude API from the device. During that hour the credential works within the developer's workspace, and it permits nothing beyond message sending and token counting. This credential is the access token issued through App Attest, the authentication method for iOS and macOS apps.